In the Compliance API feed at `GET /v1/compliance/activities`, `verification_program_role_invite_sent` records that a person was invited by email to hold a role in the organization's verification program. Two fields describe the invitation. `program_slug` is a string naming the verification program that the role belongs to, and `role` gives the role offered, either `"accountable_officer"` or `"unspecified"`. Additional `role` values may be added over time.